**Where do I block specific apps from computer use when I'm working in the Claude Code CLI? I can't find a list for it in the terminal.**

Set that list in the Desktop app. Open its Settings and add the apps under **Denied apps**. Computer use in the Claude Code CLI, the macOS-only feature that lets Claude click and type in your apps, uses the Desktop app's list.

This requires Claude Code v2.1.339 or later, so confirm your version before you depend on the list in the CLI:

```text
claude --version
```

Separately from denied apps, Claude in the CLI can only control apps that you have approved in the current session.